**Give me the short version: what got better about seeing images in Claude Opus 4.5 and Claude Opus 4.6?**

Both models have improved vision compared with previous Claude models. They perform better on image processing and on data extraction, meaning pulling information out of pictures, and the gain is particularly visible when multiple images are in context, such as several photographed receipts in one request.

The improvement carries over to computer use, where Claude Opus 4.5 and Claude Opus 4.6 interpret screenshots and UI elements more reliably than earlier models did.

Video analysis is possible as well, with one preparation step: break the video up into frames and have the model analyze those frames.